**Q: If I have Claude draft an AI usage policy with the claude-for-legal plugins, how can I tell where the wording came from?**

Look near the top of the draft. The policy-starter skill, part of the ai-governance-legal plugin in Anthropic's claude-for-legal GitHub repository, tells Claude to place a Sources block directly under the header. That block is a table of the model policies, guidance and regulations the draft drew from. It has four columns: Source, URL, Accessed and What the draft took from it. In the skill's sample table, the row for ABA Formal Op. 512 lists "Disclosure and competence framing" in the last column, and the row for Colorado SB 24-205 lists "High-risk AI definition".